**No proxy here, I hit the API directly, and the edited replay still isn't dropping anything. What else?**

Four causes remain for the preserved-thinking check not running on a request:

- The model id is wrong. Only models with preserved thinking run the check, such as Claude Fable 5.2, Claude Mythos 5.2, Claude Opus 5.5 or Claude Haiku 5.5.
- The platform lacks the thinking-binding controls.
- The beta header, with value `thinking-binding-controls-2026-08-01`, is missing.
- The field is misspelled.

In this situation the `drop_block_probe.py` self-test, which replays a thinking block after editing the first user message, prints `NOT WIRED` and exits 1. Hold off on measuring prefix breaks until that edited replay reports a `thinking_dropped` entry.